Technical requirements for a Claude support chatbot are easier to settle once the team has described a good conversation from start to finish. That description covers what the customer does, what Claude does in reply, and when each exchange takes place. Anthropic's customer support agent guide calls this description the ideal customer interaction and places the work of outlining it in the planning stage, ahead of building with Claude.